**Add a Telemetry Destination Workspace with curl on the Claude API**

Add a Telemetry Destination Workspace is called on the Claude API at `api.anthropic.com` as a POST with no body. `DESTINATION_ID` holds the telemetry destination's `tdst_...` ID, `WORKSPACE_ID` holds the `wrkspc_...` ID of the workspace to put on its list, and the API key goes in a Bearer `Authorization` header.

```bash
curl https://api.anthropic.com/v1/organizations/telemetry_destinations/$DESTINATION_ID/workspaces/$WORKSPACE_ID \
    -X POST \
    -H 'Content-Length: 0' \
    -H 'anthropic-version: 2026-10-21' \
    -H "Authorization: Bearer $ANTHROPIC_API_KEY"
```